**Keeping renamed Slack channels from gaining Claude Tag access**

Permission to rename a Slack channel is, in effect, permission to change which name-based Claude Tag rules apply to it. A rename into a rule's pattern brings the bundle, including use of its federated connections, with an exception for channels that have a guest or are shared outside their workspace. One defense is leaving elevated credentials off broad patterns. The other shuts Claude out of chosen name shapes whatever rules match them, aside from some Enterprise Grid setups, and it is called a blocked channel pattern.